Finding a contact and checking a balance or recent activity are among the things Claude can do through Versine, a marketplace plugin for money with friends. Contacts are covered by `find_contact`, `add_contact`, `update_contact` and `list_contacts`. Seven further tools in the Versine plugin are `get_balance`, `list_activity`, `get_status`, `get_permissions`, `get_gifts`, `list_my_actions` and `submit_feedback`.